**I have a pile of anonymous survey answers from staff about AI. Can I have Claude turn them into policy text, even though the policy isn't signed yet?**

Yes, if you hold the Owner role. Claude Academy's nonprofit tutorial says using the account you govern before signing is fine. Paste the responses into your organization's Claude account and ask for two sections in staff's own words: decision 2 (the encouraged, ask-first and not-permitted lists) and decision 5 (tools and connectors). Include the fixed rules in your prompt:

```
no client health or disability records; human review before anything external; no impersonation; no personal AI accounts for work
```

Go over Claude's draft with the person who will sign the policy before any of it goes in.